A developer at a fitness-app company writes a parser that labels where each Claude setting in Slack originates. It expects an ID on every origin and crashes on a few of them.

The Claude Tag API (beta, Claude Enterprise organizations only) describes each origin as a source, an object with a `type` found under `sources` on channel and workspace objects:

```json
{"type": "slack_workspace", "slack_workspace_id": "slws_011CZkZnWa7xPc3uJfZe5LgT"}
```

Two types carry no ID field. `slack_default` means the value comes from the organization's Slack defaults, and `default` means the built-in default applies. Those two explain the crashes.

For any type that does have an ID field, the field is never `null`. The parser should branch on `type` first, skip the ID lookup for `slack_default` and `default`, and read the ID directly for the remaining types.